Marcus, who is studying to become a history teacher, is about to take the final quiz of "AI Fluency for students" on Claude Academy. He is used to classes where a mark of 70% gets him through, and he wonders how many slips he can afford.

For this course the pass mark is 80% or higher, so a 70% result would fall short. The quiz has 8 questions, and if each one counts equally, the arithmetic is quick: six correct answers make 75%, which is under the line, while seven make 87.5%, which clears it. Marcus therefore aims for at least seven right and first reviews the quiz topics: the 4D Framework, AI as a learning partner and in career planning, and being the human in the loop.